**Forum answer: "My coordinator told the subagent it had permission, yet the call failed silently"**

*Question.* I run a Claude Managed Agents (beta) multiagent session with tools on the `auto` permission. The coordinator's delegation said "the user approved deleting the old build folders." The subagent's delete never happened, my session stream showed no approval request, and the subagent finished anyway. Should I have interrupted it to make it retry?

*Answer.* The symptoms match a server-side denial. Three behaviors are involved.

First, the coordinator cannot relay your intent. Under `auto`, nothing inside a subagent's thread counts as coming from you: your client posts no messages there, and the coordinator's messages don't qualify. Say it yourself on the primary thread, in `user.message` text or a `user.define_outcome` description. The relayed sentence was not necessarily ignored, since the server can read text that isn't intent and be influenced by it, even toward allowing a call. It simply lacks the standing of intent.

Second, the silence is expected. A call that pauses for your approval is cross-posted to the primary thread, but a call denied under `auto` is not. Open the subagent's own thread stream to find the tool event and its error tool result. A denial doesn't halt the subagent, which explains why it went on to finish.

Third, `user.interrupt` is not a retry trigger for this. On a thread already idle with `end_turn` it is a no-op. Even on a child thread blocked on `requires_action` (parked on a pending call), the model is not sampled: the server closes the pending calls with errors and directly re-emits `session.thread_status_idle` with `stop_reason: end_turn`. Threads of a dynamic-workflow run are outside that description and have separate interrupt rules.